**Two ways members get authorized for an MCP server**

A member can authorize an MCP server personally, by signing in and giving consent, or be authorized through enterprise managed authorization (auto-connect), where an identity assertion is issued on the member's behalf if the member's role permits it. After a settings change, the Claude Compliance API (`GET /v1/compliance/activities`) reports the state of each route in a separate field of the `mcp_server_managed_auth_updated` activity. The personal sign-in route is covered by `individual_auth_enabled`, and the assertion-based route is covered by `managed_auth_enabled`.